**The federation issuer as Anthropic's record of an SWA trust domain**

In Workload Identity Federation, a federation issuer is created in the Claude Console, and a federation rule refers to it. For workloads under Idira Secure Workload Access (SWA), the issuer represents a trust domain, which has the issuer URL and signing keys behind its JWT-SVIDs. A JWT-SVID is the short-lived token that a workload exchanges for an access token to the Claude API. Three properties of this record explain several setup choices and failures.

The first is the URL. The `iss` claim in a token is expected to be the issuer URL that was registered. When an exchange fails with `jwt_issuer_mismatch` and `iss` is the SWA trust domain's issuer URL, the repair is to copy it into `issuer_url` character for character, including any trailing slash.

Public keys are the second. In `discovery` mode the issuer must be public. If Anthropic can't reach it, the keys have to be supplied through a different JWKS source mode. A key failure reported as `jwt_kid_not_in_jwks` calls for a check that the rule's issuer holds the SWA issuer URL rather than the Kubernetes cluster's. If the URL proves right, key rotation and caching are the next suspects.

The third property is scope: one issuer covers one trust domain. Suppose a company runs `prod.example.com` and adds a second trust domain for another division. The new domain has its own issuer URL and its own signing keys, so it gets a federation issuer of its own.